Three months after her payments team put Claude on its pull requests (PRs), Ingrid, the director of engineering, is asked whether it is working. So far she has only hallway impressions.

Anthropic's AI-native SDLC playbook names the measures for Claude PR review. Two are leading indicators, drawn from data stored directly on Git. The first is time to first review, which should fall to minutes. The second is the share of review comments resolved without a human touching the branch.

There is also a lagging indicator: defects and vulnerabilities caught before merge, set against those escaping to production. Ingrid takes those figures from two places, the PR history and the incident tracker. Her report can therefore pair the review timing and resolution share from Git with the comparison of caught and escaped defects.